**Sample data rows in a Text to SQL prompt**

Including sample rows means placing a few rows of real data in the prompt, in addition to the database schema. The Claude Cookbook guide "Text to SQL with Claude" (September 23, 2024), which uses `claude-sonnet-5-5`, mentions it as a technique that may be worth exploring. The rows may give Claude more context about the structure and content of the data. They supplement the schema and do not replace it. The guide offers this as a suggestion, and its few-shot prompt itself contains the schema and example queries but no data rows.